Two account managers at a developer-tools platform on the Claude API give customers opposite answers about zero data retention (ZDR). One says, "We review whether you qualify." The other says, "You apply to Anthropic."

Both routes exist for organizations that use user profiles, the feature that lets Anthropic separate the traffic of each end customer who uses Claude through your platform. What decides the route is whether Anthropic has told the organization that its end customers apply to Anthropic for ZDR. If it has, customers apply and the platform doesn't check them itself. In the other route, the platform offering ZDR checks which end customers are eligible.

The managers need to find out whether Anthropic gave their company that instruction. ZDR in promptable offerings on certain models also requires the platform to accept terms that cover end customers' traffic.